A portfolio strategist at a drug developer is filling in a forecast request and wants certainty that the agents work from his files alone and never search the web with his question.

The clinical-trial-forecast skill in Anthropic's anthropics/life-sciences repository does not guarantee that through the request text. Its request template includes this setting:

```
Data access allowed: files only
```

The README explains that "files only" is an instruction to the agents. Keeping the question and background away from the steps that search the web is also just an instruction, and nothing enforces either one. To be sure, the README says to do two things. He turns off research connectors in Claude Science under Settings > Connectors. If the optional background text is sensitive, he leaves that field as none:

```
BACKGROUND (confidential, supplied by the person; optional)
none
```